Farmers in a growers' cooperative upload soil readings and get a written analysis from Claude. The developer has been pasting a long description of the desired layout into every request and would like to define it once.

The template pattern for Agent Skills on Claude Platform covers this. A Skill keeps its instructions in a `SKILL.md` file that Claude loads when relevant, and the pattern places a template of the output format right in those instructions:

```markdown
# [Analysis Title]

## Executive summary

## Key findings

## Recommendations
```

The remaining decision is how strict to be, and the level should match the need. Strict requirements, such as API responses or data formats, call for wording like "ALWAYS use this exact template structure". Where adaptation is useful, the same outline is offered as a sensible default that Claude may adjust to the analysis at hand.